**Q: Am I right that the Claude Managed Agents × CopilotKit finance assistant can draw charts in the chat itself, not only answer in text?**

Yes. In that quickstart, found at `managed-agents/copilot-kit-ag-ui` in anthropics/claude-quickstarts, the agent renders interactive charts inline in the conversation when it wants to show numbers. Its README names four kinds: payoff timelines, growth projections, budget breakdowns and scenario comparisons. The agent is a Claude Managed Agent, whose loop and container Anthropic hosts, while CopilotKit renders the chat in which those charts appear alongside the streamed replies.